Which process on the runner host sent a request is something a Claude Code session token cannot tell you. The token lives in an environment variable, so code that Claude executes, tools, and MCP servers launched by the session can all read and present it. What verification does establish is that Anthropic issued the token for a particular session and environment, and whether an organization user or the organization's service identity (the way Claude Tag channel sessions begin) created it. These limits describe `CLAUDE_CODE_SESSION_ACCESS_TOKEN` in self-hosted environments, a public beta for Team and Enterprise plans.